**Did Anthropic ever follow up on the security partners it named at the Claude Security launch?**

Yes. On May 21, 2026, Anthropic published an article titled "How our partners are putting Opus to work for cybersecurity." When Claude Security launched in public beta, Anthropic had also shared a set of technology and services partners building on Claude Opus. The May 21 article reported that several of those offerings were now live and collected early results. It described offerings from Wiz, Palo Alto Networks, CrowdStrike, Accenture, TrendAI, Deloitte and PwC, and said partners were reporting significant improvements in defense capabilities powered by Opus, both internally and in customer environments.